**"Claude couldn't load Office's add-in library"**

When the Claude for Outlook pane displays "Claude couldn't load Office's add-in library", your network may be blocking the address `appsforoffice.microsoft.com`. The pane is the panel inside Outlook where you work with Claude. Ask your IT administrator to allow `appsforoffice.microsoft.com`. Once the address is allowed, reopen the pane so the add-in can try loading again.